Can a PHP application print Claude's events as they arrive while the SDK automates the tool loop? Not at present. PHP developers do get automatic tool execution and conversation management through the beta tool runner, `$client->beta->messages->toolRunner(...)`, but that runner currently has no streaming mode. The limitation applies to streaming only, which sets PHP apart from Rust, whose SDK has no tool runner of any kind. The Python, TypeScript, C#, Go, Java and Ruby runners can all stream.